An app that should call Claude without carrying an API key, and without a server run by its developer, can have every install prove that it is a genuine, unmodified copy. The resulting usage is billed to the developer's workspace. This arrangement holds for development builds as well as production, provided the app runs on a physical device. In the Swift package Claude for Foundation Models (beta, targeting the Foundation Models server-side language model API of the OS 27 betas), it relies on App Attest and is the recommended `auth:` value, `.appAttest(clientID:)`:

```swift
let model = ClaudeLanguageModel(
  name: .sonnet5,
  auth: .appAttest(clientID: "clid_...")
)
```